Two warehouse planners try to link their work Smartsheet accounts to Claude, each from a personal Claude account. Both are stopped at sign-in by a message saying that the corporate identity belongs to an Enterprise that manages access through its own Claude account. One planner already has a work Claude account; the other started last week and has none.

Their employer has turned on the Claude Enterprise setting "Restrict verified-domain connectors to your enterprise," which lets only accounts in the organization connect supported services with an email address on its verified domains. The first planner should sign in to the organization's Claude account and make the connection there. The new starter, who has no Claude account in the organization, should contact an admin for access. Admins aren't notified of blocked attempts, so she has to raise it herself.